**`Failed to fetch session from Sessions API` in Claude Code**

```text
Failed to fetch session from Sessions API: Failed to fetch session logs
```

Claude Code found the cloud session you asked to pull into your terminal but couldn't read its conversation history from Anthropic's servers, so it didn't open the session. The message follows `claude --teleport`, `/teleport`, or choosing the session in the `/tasks` list. With `claude --teleport <session-id>`, Claude Code prints it and exits with code 1. Run the same teleport again, and report the problem if it fails the same way.